When a Claude Managed Agents (beta) session reaches its budget, its dynamic workflow runs pause, and raising or removing the budget resumes the runs that the budget paused. Each such resume is announced by a fresh `workflow_run.status_running` event. The same guarantee does not cover interrupts, since resuming after one might produce no `workflow_run.status_running` at all. A client therefore can't count on that event to detect every resume.